For a class presentation, a business student needs to explain how big a certain accounting and consulting firm is, and why its approach to AI might differ from that of a company using only its own records. Anthropic's November 23, 2026 Claude article interviewing KPMG's Todd Lohr gives the figures. It describes KPMG as one of the world's largest professional services firms, with more than 276,000 employees providing audit, tax, and advisory services across 138 countries and territories. It also answers the second question: much of the data KPMG handles belongs to its clients, who are often in highly regulated industries. That fact gives the article its title, "KPMG's Todd Lohr on AI when your data is also your clients' data," and frames Lohr's comments on adopting frontier AI.